Before writing a dropdown menu for a hospital supplier's admin console, a developer sketches a loop that fetches company-owned Claude add-ons one batch at a time and tracks when to stop.

That bookkeeping is unnecessary in the Anthropic Python SDK. The Plugins API list call returns an object that can be iterated directly, and the iteration requests further pages whenever it needs them:

```python
client = anthropic.Anthropic()

plugins = client.organization.plugins.list(owner_type="organization", limit=20)

# Automatically fetches more pages as needed.
for plugin in plugins:
    print(f"{plugin.id}: {plugin.name}")
```

Here `owner_type="organization"` leaves out plugins in members' personal marketplaces, and `plugin.id` and `plugin.name` supply each menu option's value and label. The call goes to `GET /v1/organizations/plugins` and needs an Enterprise Admin API key with the `read:plugins` scope. The Plugins API is limited to Claude Enterprise organizations.